**The `content` check on a compaction block**

A `compaction` block's `content` must be tested for `null` before it seeds a new message thread (beta). The block comes from compaction at a token threshold, which threads support on the Claude API, Claude Platform on AWS, and Claude in Microsoft Foundry. Once `content` proves non-null, start a new thread from the SDK thread helper's params, with `messages` set to an `assistant` message holding nothing but the block. Only the summary is then sent. When `stop_reason` is `"refusal"`, the helper has taken back the messages given to that call, so put them in the next request.